Tomasz builds a desktop tool for fitness coaches who run group classes over Zoom. His Electron app needs to react to chat messages and to people arriving, and he is unsure when to hook those features up.

According to the Zoom plugin for Claude, a partner-built plugin in the anthropics/knowledge-work-plugins repository, that wiring belongs at step five of its recommended seven-step Electron Meeting SDK lifecycle. The app first joins or starts the meeting through the meeting service (step four). It then binds the meeting controllers and events for audio, video, participants, chat and share. Binding comes after the join because controller operations made before a successful authentication or join usually fail or do nothing. Raw data and advanced modules follow as step six and are marked optional, so Tomasz can leave them out if his app has no use for them.